**Design** and **Slides** are two separate settings in the Claude for Government admin portal that let members make designs and slide decks in Claude Desktop 6.6395.0 or later. Both features are in beta and off until turned on.

1. As a tenant administrator or organization owner, go to **Settings > Config** in the admin portal.
2. Under **Product availability > Artifact types**, expand **Design** or **Slides**, turn on its switch, and click **Save changes**.
3. To turn on both, repeat step 2 for the other setting.